**troubleshooting.md in claude-code-monitoring-guide**

`troubleshooting.md` is a file in Anthropic's GitHub repository `anthropics/claude-code-monitoring-guide`, and it holds the Claude Code Troubleshooting Guide. The guide offers quick solutions for common Claude Code issues related to telemetry and to measuring return on investment (ROI). Its problems are grouped into five areas: telemetry, installation, authentication, performance and metric collection. The repository around it is a walkthrough for setting up telemetry, measuring costs, tracking productivity and calculating ROI for Claude Code usage.